**Four situations that change how a Sign in with Claude app is published**

Sign in with Claude, a Beta Service whose behavior can change, lets people sign in to your product with their Claude account through an OAuth app created in the Claude Console. Ordinarily the app starts in testing and is then submitted to Anthropic for review. Before you plan a launch, check whether one of these cases applies.

*Does the app also offer Linked billing?* Test and publish it through the Linked billing process. That process decides how the app gets published, but the sign-in rules for Sign in with Claude apps continue to govern it.

*Will only members of your Claude Console organization sign in?* The app goes live without a review. On the **Settings** tab, select your organization under **Who can link** and save; the status reads **Active**, and nobody outside the organization can sign in. If a change to the app is later under review, members can keep signing in while it runs.

*Does Anthropic invoice your organization?* With invoiced billing, publishing makes the app live immediately, and the changes you make afterward need no review.

*Is your organization's default workspace in the EU?* The Console can't send the app for review, and it can't send a later change for review either. Contact Anthropic support in both situations. Switching workspaces is no workaround, because the Console sends reviews only from the default workspace.

An app that fits none of these four descriptions follows the standard path: test it, prove the homepage's domain, and click **Submit for review**.